A solutions architect designing a support system has some steps that need careful thinking and others that must finish fast, and he asks whether one model should do both. Assembled, the support operations platform, used two. At the time of Anthropic's case study, Assembled was developing features to help companies deploy the right resource at the right time, using Claude 3.5 Sonnet for complex reasoning tasks and Claude 3 Haiku for high-speed operations. The case study describes how its platform assigns work: it analyzes the skills that different types of issues require, then automatically routes each case to the optimal handler, whether that is an AI agent or a human with specific expertise.